On a HIPAA-ready Enterprise plan, an organization can't have its AI security server rule on claude.ai uploads through the Inference hooks feature built for that purpose. That plan is named as an example, so other organizations may be excluded as well. The feature in question is file checks, which forward the details of a member's uploaded file for an allow or deny decision and are a beta for Claude Enterprise organizations.